Six regional subsidiaries of a logistics group each have their own Claude organization beneath a shared parent. To produce one group-wide total, an analyst currently collects six exports and merges them by hand.

With Centralized Management, a single report can replace the merging. An API key with the `read:analytics` scope, created at the parent organization level, can read usage and cost across the parent's child organizations in one report. The report comes from the Usage and Cost Analytics API, which is in beta, and not from the legacy Usage and Cost API.

The analyst should confirm three conditions: the group uses Centralized Management, the key carries the `read:analytics` scope, and the key was created at the level of the parent organization. With those met, the subsidiaries' usage and cost arrive together.